Creating, finding, sending and cancelling PayPal invoices are tasks reflected in the names of seven tools. `create_invoice` names creation, while `list_invoices` and `get_invoice` name retrieval. Sending appears in `send_invoice` and `send_invoice_reminder`, cancellation in `cancel_sent_invoice`, and QR code generation in `generate_invoice_qr_code`. The Claude marketplace lists all seven under the PayPal MCP server, where MCP means Model Context Protocol.